**Q: Two of my coworkers are already Members of the MCP project and both offered to sponsor me for membership. That covers it, right?**

Not if both belong to the same organization. To become a Member of the Model Context Protocol (MCP) project, which is the role for established, active contributors, you need one of two kinds of sponsorship: two Members or Maintainers from different organizations, or a single Core Maintainer or Lead Maintainer. You could keep one coworker as a sponsor and find a second Member or Maintainer at another organization, or ask one Core or Lead Maintainer instead.

Approval works by no-objection. The nomination is approved when existing Members raise no objection within 7 days.